**Landing on a free Claude account instead of a company seat**

An employee signs in through OneLogin SSO, expecting the seat that SCIM provisioning set up, and ends up in a free personal Claude account outside the organization. This happens when Claude can't match the login to a provisioned account and organization creation isn't restricted. The same failed match looks different when the recommended restriction is on: the employee gets no access at all and sees "Account creation is blocked." Both outcomes point to an SSO/SCIM email mismatch, which occurs in Enterprise plans and Console organizations that use SCIM.